Documents obtained through disclosure or discovery can carry limits on how they may be used, so their origin is checked before a timeline is built from them. The confirmation sought from the user reads: "This use is within the proceedings in which the documents were disclosed, or I have permission / consent, or the documents are now public." When the user does not confirm this, a warning is shown that use restrictions may apply and that the use should be confirmed as permitted first. Claude receives these instructions from the chronology skill in the litigation-legal plugin of Anthropic's anthropics/claude-for-legal repository.